# Research Only and Full Protocol: Comparing the Two Modes

Anthropic's clinical-trial-protocol-skill (anthropics/life-sciences repository) offers two ways to work on a medical device or drug, which it calls the intervention. On invocation, the skill tells Claude to present a menu of three choices (Research Only, Full Protocol and Exit) and to halt until the user picks one.

| | Research Only | Full Protocol |
|---|---|---|
| Menu option | 1 | 2 |
| Steps | 0-1 | 0-5, in sequence |
| Setting | `execution_mode = "research_only"` | `execution_mode = "full_protocol"` |
| Deliverable | Research summary as a formatted .md artifact | Final protocol document |

Research Only begins with the user supplying information about the intervention. The skill then investigates similar clinical trials, FDA guidance and regulatory pathways, and hands back the summary.

Full Protocol includes all of that work and adds the generation of every protocol section. It pauses after Step 4 so that the user can review the draft, and it produces the final document when the user is ready.

Choosing Research Only leaves the longer route open. Once the summary exists, the skill's completion message reports how many similar trials were found, which pathway is recommended, how many FDA guidance documents were identified and which study design is recommended. The user can then exit or continue. Continuing switches the setting to `execution_mode = "full_protocol"` and enters the full workflow at Step 2, because Steps 0 and 1 are already complete.